**Q: Could someone walk me through setting up tmux so a Claude Code mod's pictures show? I'm never sure what needs restarting.**

A mod's `Image` element needs two tmux options. For each one that isn't already set as required, run its command in your shell:

```bash
tmux set -g allow-passthrough on
tmux set -g focus-events on
```

Next, detach from tmux, attach again, and restart Claude Code. You'll need to restart Claude Code once more any time you attach tmux from a different terminal. To have both options survive a tmux server restart, add both lines to `~/.tmux.conf` too.

The options alone aren't enough: drawing inside tmux also requires tmux 3.3 or later, Claude Code v2.1.310 or later, and a supported terminal, among other conditions.